**`type: gcp_secret_manager`**

`gcp_secret_manager` is the `secret_store` type for Google Cloud Secret Manager on a self-hosted Claude Managed Agents server. With it, the server writes each new vault credential's secret to that service. Set `project` to the Google Cloud project ID, not the project number. Set `prefix` to the name prefix that you reserve for the server, such as `cma-server-prod--`.

```yaml
secret_store:
  type: gcp_secret_manager
  project: my-project        # the project ID, not its number
  prefix: cma-server-prod--
```